Claude Desktop 19.9903.1 is the version that administrators of Claude Desktop on 3P with Amazon Bedrock should reach, or exceed, on every device before February 16, 2027. Claude Code's built-in Auto mode safety check ends on that date, and afterward turns in Auto mode can fail on earlier versions. Administrators who install Claude Code on SSH hosts themselves should update those hosts first.